Watching releases pile up, a maintainer of the Claude Agent SDK for Python asked what would happen if the project ran short of room on the package index. PyPI caps the total size of the `claude-agent-sdk` project at 150 GiB. That cap was raised from 50 GiB in pypi/support#12262, and it is separate from the limit on individual files.

The publish job does not wait for PyPI to enforce the cap. It refuses a release if that release would take the project past 95% of the 150 GiB. The refusal comes before anything is uploaded, so none of the refused release's files reach PyPI.